Every time Devraj, a grant writer, starts something new in Claude Cowork, he pastes in the same paragraph about who he is and what he is working on. He keeps it in a note on his desktop and is tired of copying it.

What he is missing is memory, which can be set up in Claude Cowork in two ways. One is to write a global instructions block. The other is to create a project for a stream of work that is already under way. The Claude Academy course "Introduction to Claude Cowork" suggests five sentences as a starting exercise for the global instructions block. Devraj could trim his desktop note to five sentences and use that, or he could create a project for the foundation application he is in the middle of.